One oversized picture among 30 is enough to trigger a rejection from the Claude API. With 20 images or fewer, each may measure up to 8000x8000 px. Beyond 20, a tighter per-image dimension limit governs all of them, and any image over it is refused. The response tells the developer the pixel limit currently in force, and it can be recognized as an `invalid_request_error` whose message mentions "many-image requests".